To put a Claude API-compatible model gateway with one long-lived credential in front of self-hosted Claude Managed Agents, keep the default provider and supply two values. The gateway's address goes in `ANTHROPIC_BASE_URL`. Its credential goes in `ANTHROPIC_API_KEY`, or in `ANTHROPIC_AUTH_TOKEN` with the API key removed. A Docker Compose install should get these from `.env` rather than from your shell. Because anything set in the shell overrides `.env`, start every `docker compose` command with `env -u ANTHROPIC_BASE_URL -u ANTHROPIC_API_KEY -u ANTHROPIC_AUTH_TOKEN`.